**Claude Fable 5 fallback: server or SDK**

Claude Fable 5 supports two places for refusal fallback. A refused request can be detected and sent on to another model on the server, or the same can be done in the SDK. Fallback here means that a different model takes a request after it has been refused. Both options are covered in the Claude cookbook guide "Classifier fallback and billing for Claude Fable 5", available at https://platform.claude.com/cookbook/fable-5-fallback-billing-guide.